**Worked Example: Looking Up Two Supplies with the procedure-coding Skill**

Suppose a supply record names a dressing and a tray dispensed at a visit. Under the procedure-coding skill in Anthropic's anthropics/healthcare repository, both go on Claude's abstracted list of billable services as HCPCS Level II items, whose codes are one letter plus four digits. Step 2 of the skill requires a search for each listed item before any code is committed, so both items get a lookup.

**The dressing.** Claude calls `search_codes` with the supply name and passes the encounter date as `as_of`. Assume that the first results are too general. The skill allows one refinement, so Claude searches again using the more specific wording that the record gives for the dressing. This time a match appears. Claude confirms it with `validate_code`, supplying the same `as_of` date that it used in the search, and commits to the code.

**The tray.** The first `search_codes` call, again dated to the encounter, returns nothing suitable, and the refined query does no better. Two searches have now been spent. The skill regards one or two searches per item as sufficient and says, "Do not loop on the same item." Claude moves on.

**The outcome.** The dressing's validated code goes on the claim list. The tray falls under a rule from Step 3: when an abstracted service has no matching code in the lookup results and Claude cannot confidently propose one, it omits the service rather than guessing. No code for the tray appears in the final answer.